**As the DBA, I run `cma-server migrate` by hand for our self-hosted Managed Agents servers. They now log `could not be checked` at startup, and risk detection isn't showing. Did I miss a grant?**

Yes. Both `could not be checked` and `lacks privileges` in the startup log mean that the database role the servers use needs privileges on the new risk detection tables.

Since you run the migration yourself:

1. Set `CMA_STORE__MIGRATE_GRANT_TO` to the servers' role.
2. Run `cma-server migrate` as the role that owns the tables.
3. Restart the servers.

The Kubernetes route is different. There, you set `migrate.grantTo` in your values file to the name of the servers' role and apply the change.